A competition proof can be verified correct and still be written badly. It may narrate its own discovery, prove a stronger bound than it needs, lean on "Obviously…", generalize for no gain, carry short lemmas cited only once, split into unexplained cases or compute without signposts. These seven faults are the anti-patterns that the presentation agent of the math-olympiad skill is told to flag and fix when it rewrites a verified proof. The list appears in `presentation_prompts.md`, one of the skill's reference files in Anthropic's claude-plugins-official repository on GitHub.